To find the notes, transcript or any doc or whiteboard that Claude produced on a video call, a participant opens that meeting's own page in claude.ai. Viewing it and editing Claude's work are open to invitees from the same organization, and sharing with other colleagues in the organization is done from there. One such page exists per meeting in Claude Meetings, the beta Anthropic announced on November 12, 2026.